The Console form for Claude Managed Agents environment-variable vault credentials defaults to header-only injection, whereas an API create that omits `injection_location` enables header and body. The difference matters for a client that sends the secret in a form or JSON field: the opaque placeholder passes through literally, and the service rejects it with its own authentication error. Tick body injection in the Console form, or `POST` the credential with:

```json
{"injection_location": {"body": true}}
```